Sofia's analytics product is a Model Context Protocol (MCP) client, and she has just taught it to handle HTML user interfaces. She needs servers to learn both that it can do this and which content type it accepts.

The matching feature is the MCP Apps (UI) extension. In MCP 2026-07-28, a client announces it through the `extensions` field of `ClientCapabilities`, where each key is an extension identifier and each value is that extension's settings object. The identifier here is `io.modelcontextprotocol/ui`, and its settings carry a `mimeTypes` array:

```json
{
  "extensions": {
    "io.modelcontextprotocol/ui": {
      "mimeTypes": ["text/html;profile=mcp-app"]
    }
  }
}
```

Sofia copies the MIME type in full, including the `;profile=mcp-app` part. She also keeps the `io.modelcontextprotocol/` prefix on the key, since extension keys MUST follow the `_meta` key naming rules with a mandatory prefix.